**Q: We already configured client authentication for our Linked billing OAuth app. That also lets our back end call the Claude API, right?**

It doesn't, because these are two separate setups. Client authentication proves to `auth.claude.com`, Anthropic's authorization server, that a request comes from your app. It uses a client assertion, a short-lived JWT from your identity provider. Calling the Claude API is a different job: the operator service account, the non-human account that bills your linked customers, authenticates through a federation rule of its own. That rule is what lets your back end act as the service account on the Claude API. In the Linked billing beta you therefore configure both, client authentication on the app and a federation rule for the operator.